**True or false: EFS customer-owned storage on Amazon S3**

These statements concern customer-owned storage, a feature of Enterprise Frontier Safeguards (EFS, in beta) that keeps a workspace's Sealed Safety Data in a bucket in your own cloud account.

**"The whole setup happens inside the Claude Console."**
False. Three steps take place on the cloud side: updating your cloud organization's policies to allow access from select external accounts, creating the bucket and its encryption key, and creating the roles that give Anthropic access. Connecting the bucket and testing the setup come fourth, in the Claude Console. A workspace can use the bucket once that test passes.

**"As long as the bucket exists, storage keeps working."**
False. Deleting the bucket, the key, or the roles stops the bucket from working. Some test accounts have a cleanup job, so ask the team that manages the account to confirm that no automation deletes these resources.

**"A cURL request to the Admin API for this setup needs both a version header and a beta header."**
True. Every such request sends both, along with an access token that has the `org:admin` scope:

```bash
-H "authorization: Bearer $ANTHROPIC_AUTH_TOKEN" \
-H "anthropic-version: 2026-10-21" \
-H "anthropic-beta: efs-2026-10-01"
```

**"The `ant` CLI and the SDKs hide the details of a refused request."**
False. The CLI prints the response body in full, and an Anthropic SDK call fails with an error whose text includes the complete body. In both cases the field to look for is `error.details.error_code`.